Keeping a Claude Code hook script safe from injection starts with quoting: variables should always be written in double quotes, as in `"$variable"`. The script should also use `set -euo pipefail` and validate all of its input fields, and running `hook-linter.sh` over it helps catch issues. These four measures are what the plugin-dev hook-development scripts README, in the anthropics/claude-plugins-official repository, lists under "Injection vulnerabilities".